Chat and session tags, which label individual Claude Enterprise conversations for spend reporting, don't work on chats in a project or on Claude Code with a project set, since those use the project's tags. They also don't work on incognito chats, Claude Mobile, Remote Control, self-hosted runners, or Cowork scheduled tasks in the cloud. Surfaces excluded from project tags are excluded here too: Claude for Office, Claude in Chrome, Claude Design, Claude in Slack and Microsoft Teams, Claude Meetings, Artifacts, voice mode, the Claude API and Console, and Claude Code through Amazon Bedrock, Vertex AI, a gateway, or an API key. Claude Code on the web is the exception.